Adding a category such as "subscription changes" to an existing Claude ticket router raises a practical question: how soon will tickets of that type be routed well? One way to find out is to introduce the new type, track accuracy on it, and note when it reaches a satisfactory level, for example above 90 percent. Getting there within 50–100 sample tickets meets the suggested goal for the metric known as adaptation speed.